**Q: My MCP server's URL has a credential in it. I believe Claude Code keeps that out of its debug logs now. Is that so?**

Yes. Claude Code 2.1.257 improved the debug and error logs for MCP connections and OAuth so that credentials carried in a server's URL or in its request headers are redacted. The release also included a change for the Claude apps gateway. Sign-in requests and token refresh requests now verify the gateway's pinned TLS certificate. The managed settings fetch already performed that check, and 2.1.257 extended it to those two kinds of request.